**Q: Is the Claude Science desktop app covered by Anthropic's BAA?**

No. Coverage under Anthropic's Business Associate Agreement (BAA) isn't available for the Claude Science desktop app, so keep protected health information out of Claude Science.

Local storage doesn't change this. Although conversation history and files live on the member's computer, each request to Claude sends Anthropic the conversation so far. That includes the member's prompts, the contents of files Claude has read, code and command output, connector results, and images Claude is shown.

The standalone app has closed, with access ending on December 16, 2026 (January 8, 2027 for Enterprise).